**Design note: connect, retrieve, gate, persist**

*Subject:* grounding a Claude Managed Agents deployment in MongoDB Atlas, after the Claude Cookbook fraud-review example published June 22, 2026.

**Boundary.** Anthropic runs the agent loop and sandbox for Claude Managed Agents, and the application controls the path to the database. The design needs no platform-level MongoDB integration, only custom tools and MCP toolsets.

**Connect.** MongoDB Atlas can be reached through a host-side custom tool, a self-hosted sandbox or self-hosted MCP. Whichever of the three is chosen, the MongoDB secret remains on the developer's side.

**Retrieve.** Four pipeline builders can be lifted into the agent's tools:

- vector search with `$vectorSearch`,
- full-text search with `$search`,
- hybrid search with `$rankFusion`, which merges the two by reciprocal rank fusion (RRF),
- graph traversal with `$graphLookup`.

**Gate.** Risky decisions wait for a person. The mechanism is native to Claude Managed Agents: the session goes idle with the stop reason `requires_action` and resumes once the application answers. In the example, the agent calls a custom tool named `escalate`, and the application routes that call to a human reviewer.

**Persist.** Decisions, an append-only audit trail and AP2 receipts are written to the cluster that served the retrieval queries.

**Rationale for a single engine.** Many agent stacks combine a vector database, a keyword engine, a graph store and an operational database, and each seam adds an integration and a credential. Here one cluster serves as the retrieval store and as the system of record, so whatever the agent did is durable in the place it read from. This application-controlled store is distinct from the memory features that Claude Managed Agents manages natively, and the two are complementary.